**An investor demo got this reaction: "Oh, so this is Anthropic's app?"** *We were flattered. The product is a contract-drafting workspace built on Claude Managed Agents. Should we lean into the confusion?*

No, that reaction points to something you should fix. The branding guidelines for Claude Managed Agents (in beta) say that a partner's product should maintain its own branding. It should not appear to be Claude Code, Claude Cowork, or any other Anthropic product. The last part is broad, so steering clear of those two products alone doesn't cover it. You can still credit Claude with an allowed wording, such as "{YourAgentName} Powered by Claude" if your agent already has a name. The identity that users see should be yours, and they should understand that your company made the workspace.